Sofia, a freelance designer who is learning to code, opens the configuration file of her new Cloudflare Workers MCP project and finds a block she did not write and does not understand. She wonders whether she has to study it, call it from her code, or remove it.

The block configures Durable Objects, and the `build-mcp-server` skill in Anthropic's mcp-server-dev plugin labels it boilerplate. The `remote-mcp-authless` template ships it in `wrangler.jsonc`:

```jsonc
"durable_objects": {
  "bindings": [{ "class_name": "MyMCP", "name": "MCP_OBJECT" }]
}
```

It is there because `McpAgent`, the Cloudflare wrapper that her `MyMCP` class extends, uses Durable Objects for session state. The developer does not interact with them directly. Sofia can leave the block as the template wrote it and spend her time on the tools she registers through `this.server` in `src/index.ts`.